**Q: What has to change for staff and managers before agents pay off, per BCG?**

Boston Consulting Group (BCG) said in Anthropic's 2026 State of AI Agents report that getting real business impact from agents requires multiple changes happening simultaneously. Two of them concern people and management. First, workers at all levels will need to reskill so they can collaborate with agents. Second, quality controls and managerial systems need to evolve to handle non-human work product. BCG presented these changes as requirements for its forecast that 2026 will mark the shift to agents driving measurable impact on business results beyond coding.